The problem-first workflow of the Model Context Protocol (MCP) Transports Working Group puts the problem ahead of the solution. Its first step is to create a core problem statement in the `modelcontextprotocol/transports-wg` repository on GitHub. The statement aligns the group on what the problem is and what its requirements are. Defining a solution with other interested participants is the step that follows.